A firmware team's build assistant shows a sidebar of jobs in progress. A compile finished a moment ago on the build server, though its output hasn't yet been sent to Claude. The developer needs a rule for whether that call still counts as open.

With async tools on the Claude Messages API, the rule depends on the conversation. A call is an async call when its first result, the one in the `user` message right after the call, is a running result: a `tool_result` block with `status: "running"`. It counts as running until its final result, any other `tool_result` block for that call, is in `messages`.

So the compile call is still running even though the server is done. The application ends it by adding the final result to `messages`.